Starting video or audio in the Zoom Video SDK requires a stream object, because the calls are `await stream.startVideo()` and `await stream.startAudio()`. That object should be requested only once `await client.join(...)` has run. According to the partner-built Zoom plugin for Claude, in its reference "Forum-Derived Top Questions (Video SDK)", the step that supplies it is:

```
stream = client.getMediaStream()
```